Unlinking an app from linked billing, the beta Claude Console feature that bills an organization for Claude usage in a third-party app, takes effect quickly but not instantly. New calls usually stop within about 10 seconds. Calls that are already running finish, and they are billed to the organization. Past usage stays in Usage and Billing. To link the same app again, the connection has to be approved again.